**`__SYSTEM_PROMPT_DYNAMIC_BOUNDARY__` in a Claude Code `--system-prompt`**

`__SYSTEM_PROMPT_DYNAMIC_BOUNDARY__` is a line that can be placed inside the text passed to Claude Code's `--system-prompt` flag. Claude Code 2.1.275 (September 17, 2026) improved prompt caching for such prompts: the text above the line became cached globally. The SDK's array form of the system prompt already had that treatment.

```
This text is above the line and is cached globally.
__SYSTEM_PROMPT_DYNAMIC_BOUNDARY__
This text is below the line.
```